**Who the instrument-data-to-allotrope skill serves**

The `instrument-data-to-allotrope` skill in Anthropic's bio-research plugin is intended for scientists who need to standardize instrument data for LIMS (laboratory information management system) software, data lakes or downstream analysis. Its description lists four common triggers: converting instrument files, standardizing lab data, preparing data for upload to LIMS or ELN (electronic lab notebook) systems, and generating parser code for production pipelines.